**Field validation errors in the Zoom REST API**

A field validation error is a Zoom response with code 300, the message "Validation Failed." and a list of rejected fields. The REST API common-errors reference in the partner-built Zoom plugin for Claude advises three checks for it. Compare each field's format with the API documentation, verify that the required fields are present, and make sure the data types match, paying attention to number vs string.